Cost values in the Repository breakdown table of the Claude Code Review analytics dashboard (claude.ai/analytics/code-review) are estimates. They use list price, with no discounts or credits subtracted, and their scope is limited to reviews that Claude posted on a pull request. An organization needing invoice-accurate Code Review spend should turn to its Anthropic bill.